**PHI with a Claude model that requires 30-day data retention: is there a supported route?**

Start with your Anthropic account team. To use protected health information (PHI) with a Claude model that requires 30-day retention, ask them about a separate HIPAA-ready organization. Send no PHI until they confirm that it's ready.

An ordinary workspace with 30-day retention may be off limits for this data. If your Business Associate Agreement (BAA) covers PHI only when you use zero data retention (ZDR), PHI must not go through a workspace that has 30-day retention turned on.